The zoom-meeting-sdk-windows skill, part of the partner-built Zoom plugin in anthropics/knowledge-work-plugins on GitHub, records which SDK release its documentation describes. Its documentation version line reads "Based on Zoom Windows Meeting SDK v6.7.2.26830". That SDK is Zoom's native C++ library for embedding meetings into Windows desktop applications and for building headless bots, and the skill's guides were written on the basis of that release.